The unified Claude experience brings Claude Cowork's capabilities into ordinary conversations. Every conversation starts as a chat. When a task needs it, Claude uses Cowork's capabilities, with permission to read, edit and create files the user chooses, so that it can complete the task rather than just describe how to do it. Anthropic is rolling the unified experience out across plans. Until it reaches a given account or organization, Cowork appears next to Chat.